To know whose camera can be subscribed to at a given moment, a Zoom RTMS client in single-individual-video mode watches the signaling socket. The Zoom plugin's RTMS lifecycle guide in anthropics/knowledge-work-plugins maintains a Set named `activeVideoUsers`, updated from the `user_id` values in each event's `participants` list. IDs are added when `event_type` is 8, PARTICIPANT_VIDEO_ON, and removed when it is 9, PARTICIPANT_VIDEO_OFF. The removal branch reads:

```javascript
if (eventType === 9) { // PARTICIPANT_VIDEO_OFF
  for (const participant of participants) activeVideoUsers.delete(participant.user_id);
}
```